Rule 26 of tinyshop's `RULES.md`, in Anthropic's claude-cookbooks repository, covers imports in this sample shop service. An import never stops on a bad row and never takes part of one. It reports the line number and the reason, then carries on. A row with too few or too many fields is a bad row. Rule 17 treats shipping in a similar way: shipping a batch never fails on an unknown order id, and it reports the id instead.